Support staff at a ski-resort concierge app flag two kinds of incomplete answers from `claude-opus-5-6`. One follows long searches about road closures, and the other appears whenever the app's own lift-ticket lookup is involved. Both get filed as the same bug.

The Claude API reports them differently in the response's `stop_reason` field. `pause_turn` concerns server tools, which Anthropic runs, such as web search: the API executes them in a server-side agentic loop and paused that loop on a long-running turn. The app passes the paused response back as-is with the same tools.

`tool_use` means Claude called a client tool, one the app's code runs, like the ticket lookup. The app runs it and returns `tool_result` blocks. A server tool called in the same parallel group has not run yet, and the API runs it once those results arrive.